A site reliability engineer is asked to move a bot that works on a colleague's laptop onto real servers, possibly several copies of it. The bot is the Linear × Claude Managed Agents bridge from anthropics/claude-quickstarts, and its setup guide lists four production changes.

1. Replace the ngrok tunnel with a real deploy, such as Cloudflare Workers or Fly.
2. For multi-instance deploys, move the in-memory `seenEventIds` Set and the pending OAuth `state` map to Redis or a database.
3. Replace `.linear-tokens.json`, the file of Linear tokens, with a real secret store. The bridge writes it owner-only (`0600`) and replaces it atomically, which the guide calls enough for a laptop and not for a server.
4. Narrow the Anthropic webhook endpoint's event subscription to exactly the events that the bridge handles.